To learn why a Zoom meeting chat message failed to send, a Windows app checks the error code from the send call. In the partner-built Zoom plugin's Meeting SDK chat example, bad message parameters appear as `SDKERR_INVALID_PARAMETER`, a lack of permission to send chat as `SDKERR_NO_PERMISSION`, and unavailable chat as `SDKERR_WRONG_USAGE`, which may mean the app is not in a meeting. A sent message gives `SDKERR_SUCCESS`. Anything else falls to the switch's default case, which prints the code. These are values of `SDKError`, the type returned by `SendChatMsgTo(msgInfo)`.

```cpp
SDKError err = g_chatController->SendChatMsgTo(msgInfo);
```